Checking how a phone agent behaves before it goes live takes three steps from Claude: generating test scenarios, running simulated calls against the draft agent, and reading the results scenario by scenario. The calls in this process are simulations aimed at a draft. The tool that provides this pre-launch testing is the connector for ThunderPhone, a voice AI platform, listed in the Claude marketplace.